Zoho Books feeds the invoice-chase skill in Anthropic's Small Business plugin through two calls:

```
list_invoices   status=overdue   (sort by due_date)
list_contacts   filter_by=Invoice.OverDue
```

Each `list_invoices` row carries `due_days`, `balance`, `customer_name`, `email`, `reminders_sent`, `last_reminder_sent_date` and the hosted `invoice_url`, which goes into the reminder. The `list_contacts` call gives the total per customer. Because Zoho Books has no send-reminder tool, reminders route to the mail connector or come back as copy.